`client.messages.create` in the Claude Python SDK can load several Agent Skills at once. A prompt covering more than one kind of work therefore stays a single request, with each Skill named in the `container` parameter and the code execution tool enabled. Here the pre-built `xlsx` and `pptx` Skills join a custom Skill:

```python
client = anthropic.Anthropic()
response = client.messages.create(
    model="claude-opus-5-6",
    max_tokens=4096,
    container={
        "skills": [
            {"type": "anthropic", "skill_id": "xlsx", "version": "latest"},
            {"type": "anthropic", "skill_id": "pptx", "version": "latest"},
            {
                "type": "custom",
                "skill_id": "skill_01AbCdEfGhIjKlMnOpQrStUv",
                "version": "latest",
            },
        ]
    },
    messages=[
        {"role": "user", "content": "Analyze sales data and create a presentation"}
    ],
    tools=[{"type": "code_execution_20250825", "name": "code_execution"}],
)
```